Customer bucket setup for Enterprise Frontier Safeguards (EFS) includes two options for the platform that serves the customer: looking up buckets and reusing a linked workspace. Either party may hold a bucket, and that affects later work. If the platform holds a customer's bucket, the platform's team reviews the Safety Cases. If the customer holds it, the customer reviews its own Safety Cases, and the platform cannot respond to those, although it remains the customer's contact for them.